**Design note: what to record about an MCP tunnel deployment in Claude Enterprise**

A platform team that runs an MCP tunnel for Claude Enterprise wants one short record per deployment. The tunnel stack includes `tunnel-client`, which holds long-lived outbound connections to Anthropic, `mcp-proxy`, which reaches the team's MCP servers, and `setup`, the setup component. We propose three parts for the record.

*Configuration.* The stack is configured through proxy settings and chart values, so the record holds both. The routes deserve particular care, because the port and protocol that `mcp-proxy` uses toward each MCP server are whatever the routes specify. A reader of the record should be able to derive those firewall rules from it.

*Release.* A release of the tunnel stack has a version and digests, and the record lists both for the release in use. Install and upgrade pull from `us-docker.pkg.dev` or from the team's own registry mirror over 443 TCP. Before either step, cosign performs verification and needs `us-docker.pkg.dev` and `tuf-repo-cdn.sigstore.dev`. The record states which registry the deployment uses.

*Limits.* Tunnel credentials have set lifetimes, and MCP tunnels are also subject to maximums. The record therefore names each credential in use, such as a connect token or a setup token, and notes when it expires. Certificates expire as well and get the same treatment. Anyone who plans to grow the deployment checks the plan against the maximums first.

The three parts change for different reasons. A new MCP server touches the configuration, an upgrade changes the version and digests, and a renewal updates the expiry dates.